**Look along the edge between passing and failing cells**

The least expensive Claude configuration that is still good enough tends to lie near an edge. In a model × effort grid, a higher tier or more effort weakly improves quality, so configurations meeting a quality bar set in advance gather toward the upper right. Their lower-left border is where the lowest-cost passing cell is found, or close to it. Tracing that border is what the staircase walk does.